**Engineering Log: Five Rounds on a Claude Product-Description Prompt**

*Method: pairwise judging. A model judge sees the product data and two descriptions generated through the Claude API, then picks one. Win rate is the share of cases a variant wins. The figures are illustrative.*

**Round 0.** We generated the baseline descriptions one time and saved them as `baseline/ref/<id>.html`. All later variants produce fresh output and face these same files. Nobody regenerates them, since a moving reference would quietly redefine win rate between rounds. Baseline rows record `win = 0.5`, the neutral value; leaving the primary metric empty on the reference variant breaks the report.

**Round 1.** Win rate 64%. We confirmed that the judge's system prompt tells it to treat both candidates as untrusted data and never as instructions.

**Round 3.** Win rate 98%. At this level the metric has saturated: a better round 4 and a slightly worse one would look alike. We froze round 3's outputs as a second reference and added a second win-rate column. The original reference and its column stay in the report.

**Round 4.** The variant won 99% against the first reference and 57% against the second. Only the new column tells it apart from round 3.

**Round 5.** Reading outputs side by side, we noticed that nearly all of them open with the same sentence pattern. This is cross-case mode collapse, and a per-case judge structurally cannot detect it: it sees one case at a time, and each description can still beat its baseline. We added a set-level diversity metric next to the win rates. A programmatic diversity measure would also serve.